**Q: I'm fairly new to Docker. The disk is full on our self-hosted Claude Managed Agents Compose host and I was told to pick a session to sacrifice. How do I find it and shut it down?**

List the volumes, pick one from a session you no longer need, then find that session's container. Session volumes are named `<project>-ws-<session-id>`, so the name gives you the ID.

```bash
docker system df -v
docker ps --filter label=cma-server.session=<session-id>
```

Stop the container that the second command shows with `docker stop`. Stopping it also removes it. Repeat the lookup and the stop for any session that's filling the disk. The volume itself is deleted in a later step, after an optional copy of its files.